Sometimes the SPIFFE ID inside a token is legitimate, belonging to your workload or to the spiffe-helper that keeps its token in a file, yet the federation rule was written for a different ID. With Idira Secure Workload Access and the Claude API's Workload Identity Federation, the correction is to update the rule's `subject_prefix` to fit the ID found in the JWT-SVID's `sub` claim. Make that change only if the ID is one of those two. The failure reason that calls for it is `match_subject_prefix`.